Shared memory with chat is a feature of Claude Cowork sessions in the cloud. Claude starts a task from what it already remembers from the user's chats, and what comes up during the Cowork task carries back to chat. To run a single task without memory, the user turns "Memory" off in the "+" menu before sending the first message. The choice is set when the task starts and can't be changed later.